Purely to hand over three venue brochures, a wedding-planning app defines a dummy tool, forces the model to call it, and replies with text it had all along. That is an extra request for nothing.

The Messages API accepts search results as top-level content. A `search_result` block, which lets Claude cite your text by its `source` and `title`, can sit directly in a user message's `content` array. No tool is defined and none is called:

```json
{
  "role": "user",
  "content": [
    {
      "type": "search_result",
      "source": "kb://venue-orchard-barn",
      "title": "Orchard Barn Brochure",
      "content": [{ "type": "text", "text": "The barn seats 120 guests." }],
      "citations": { "enabled": true }
    },
    { "type": "text", "text": "Will 100 guests fit?" }
  ]
}
```

This placement is specific to the Messages API. Managed Agents accepts `search_result` blocks only in tool results, with `citations.enabled` set to `true` in each block, and its `agent.message` events don't include citations.